Getting the bytes of a file from a Claude Managed Agents session takes three steps in Go: request the file by ID, read everything with `io.ReadAll(resp.Body)`, and release the body with `resp.Body.Close()`. The namespace changes between listing and fetching. The Anthropic Go SDK lists session files under the beta path `client.Beta.Files`, while the request for content goes to the path without `Beta`, `client.Files.Download`:

```go
// f is a file from client.Beta.Files.ListAutoPaging
resp, err := client.Files.Download(ctx, f.ID, anthropic.FileDownloadParams{})
if err != nil {
    panic(err)
}
data, err := io.ReadAll(resp.Body)
resp.Body.Close()
```